The roi-attribution skill in the partner-built Common Room plugin tells Claude not to answer "is this play worth it" with a yes or no. A play is a Common Room segment, and the analysis has no control group to compare it against. Claude instead says whether the evidence is thin or strong and names what would firm it up, such as contact-level matches, a second month or a comparable play.